**Questions and answers on looking back: retrospectives and decision records**

These answers come from the stakeholder-update skill in Anthropic's product-management plugin (knowledge-work-plugins repository).

**How is a retrospective structured?**
It has five steps. Set the stage by reminding the team of the goal and creating psychological safety. Gather data on what went well, what did not go well and what was confusing. Generate insights by identifying patterns and root causes. Decide actions. Close by thanking people for honest feedback.

**How many actions should come out of it?**
The team picks 1-3 specific improvements to try next sprint. The skill warns, "More than that and nothing changes."

**What keeps people engaged?**
Following up on previous action items does, since people stop engaging if that never happens. The skill also advises focusing on systems and processes, not individuals, and varying the format occasionally so that it does not go stale.

**When should a decision be written down?**
An Architecture Decision Record (ADR), which documents an important decision for future reference, should be written close to when the decision is made and not weeks later.

**What belongs in it?**
It names who was involved and who made the final call, and it gives context generously, because future readers will not have today's context. It stays short, with one page being better than five.

**What if the decision was wrong in hindsight?**
The skill says it is okay to document such decisions, and to add a "superseded by" link.